**Reference: plain-language wording in the stakeholder-summary skill**

The stakeholder-summary skill, part of the commercial-legal plugin in Anthropic's claude-for-legal repository, supplies Claude with seven model translations from legal findings to business language. They are written in the customer's voice.

| Finding in the review | What the business reader is told |
|---|---|
| "Liability capped at 12 months fees" | If the vendor breaks something, the most we can recover is a year's worth of what we paid. |
| "No termination for convenience" | Signing locks us in for the full term, and we can't cancel simply because we stop using it. |
| "Auto-renewal with 60-day notice" | The contract renews by itself each year, and cancelling means telling the vendor two months ahead of the renewal date. |
| "No IP indemnity" | Should someone sue us claiming the tool infringes their patent, the vendor isn't on the hook to defend us. |
| "Subprocessor list not disclosed" | We don't know which other companies will have access to our data through the vendor. |
| "Data deletion within 30 days of termination" | Our data is deleted within a month of cancelling, so export what you need before then. |
| "SLA credits capped at 10% of monthly fee" | An outage earns a small credit, which won't cover what the downtime costs the business. |

The skill pairs these with a list of things to keep out of the summary:

- Section numbers and defined terms in quotes are omitted.
- The word "notwithstanding" is not used.
- The word "indemnification" is replaced by "they cover us if" or "we cover them if."
- Risk matrices with colored dots are excluded, unless this particular stakeholder has specifically asked for them before.
- Caveats that the summary isn't legal advice are dropped, because the stakeholder knows who sent it.